**A Claude Code plugin that loads by itself at session start**

If you want Claude Code to load a plugin each time a session begins, without installing it and without typing a flag such as `--plugin-dir`, location is what matters. Place the plugin's folder in your personal skills directory, `~/.claude/skills/`, and make sure it includes a manifest at `.claude-plugin/plugin.json`. Folders that meet both conditions are called skills-directory plugins. Automatic loading depends on policy: an administrator can block skills-directory plugins, and then Claude Code leaves them out.